After a fresh install of Claude Desktop, getting to a coding session means opening the app and signing in, and then choosing the right area of the app. Chat and Cowork are part of the same application, but the one to click for Claude Code is the tab named Code.